A design lead at a furniture maker trimmed oversized files from her design system last week. Looking at the record of her company's move from claude.ai/design to Claude, she still sees it listed with the same size problem and wonders whether her cleanup failed.

"View last move," in the Claude Design menu in Claude, shows the most recent organization-wide move, however long ago it ran. A reason listed there may be out of date, so it can describe the design system as it was before her cleanup.

For a current answer, she opens the design system in standalone Claude Design and clicks "Check" on the "Check whether this design system can move to Claude" card. If it says "Nothing found in the way," she moves the design system the same way as a project.